On a session returned by Claude Managed Agents (beta), `agent` is a resolved snapshot: the configuration the session runs with once `agent_with_overrides` has been applied. In the Python example below, `agent.model.id` reports the overriding model, `claude-sonnet-5-6`, and `agent.system` reflects the system prompt having been cleared.

```python
override_session = client.beta.sessions.create(
    agent={
        "type": "agent_with_overrides",
        "id": agent.id,
        "model": {"id": "claude-sonnet-5-6"},
        "system": None,
    },
    environment_id=environment.id,
)
print(f"Model: {override_session.agent.model.id}")
print(f"System: {override_session.agent.system}")
```